The maintainer of an open-source library had a house style for credit lines in commits and pull requests, and she kept editing by hand the lines Claude Code added. Those lines had just changed: Claude Code 2.0.60 (December 6, 2025) added the model name to "Co-Authored-By" commit messages. Three days later came the feature she needed. Claude Code 2.0.62, released December 9, 2025, added the `attribution` setting for customizing commit and pull request bylines. That release also deprecated the older `includeCoAuthoredBy` setting. For a maintainer on 2.0.62 or later who wanted bylines in her own style, `attribution` was the setting to configure, and any existing configuration that relied on `includeCoAuthoredBy` was now built on a deprecated option.